**MCP resources are application-driven**

Resources in the Model Context Protocol (MCP) are passive, read-only data sources, such as file contents or database schemas, that a server exposes as context. They are application-driven. The AI application, rather than the model or the server, chooses how to retrieve that context, how to process it and how to present it. MCP sets no required UI pattern for discovering resources, so each application may build whatever interface suits its needs.